# From administrator to user: the path of an `sshConfigs` entry in Claude Desktop on 3P

In Claude Desktop on 3P (third-party), `sshConfigs` is the managed configuration key that offers SSH connections in Code's environment menu. This entry uses all six attributes:

```json
{
  "sshConfigs": [
    {
      "id": "team-dev",
      "name": "Team dev box",
      "sshHost": "dev@devbox.corp.example.com",
      "sshPort": 2222,
      "sshIdentityFile": "/Users/dev/.ssh/team_key",
      "startDirectory": "~/projects"
    }
  ]
}
```

**Writing.** Three attributes are required. `id` is an identifier of your choice that is unique in the list, `name` is the text shown in the menu, and `sshHost` is a host, user@host, or an alias from the user's `~/.ssh/config`. The optional `sshPort` is an integer from 1 to 65535. `sshIdentityFile` points to a private key file on the user's device, whereas `startDirectory` is a folder on the host, beginning with `/` or `~/`, where sessions start.

**Delivery.** A value set in an MDM profile, the local configuration file or the Enterprise Admin Console applies without approval. One that a bootstrap server delivers waits for the user's approval, unless machine-scoped device management set the server's address. The `trustBootstrapDelivery` key overrides that default.

**Replacement.** If Claude Code's user settings contain an entry whose ID is also `team-dev`, the user's entry takes the place of the administrator's.

**Connecting.** The connection is checked against `sshHostAllowlist`. The app does not ask the user to confirm the host first, but SSH performs its own host-key checks. When the host is missing from the user's `known_hosts`, the first connection may ask the user or fail.

**Default choice.** While `disableDesktopLocalSessions` is on, new sessions default to the first SSH connection in the user's list, and that connection can come from `sshConfigs`.